Delegating a goal to Claude Duet, a proactive agent, rests on four habits:

- **Share your intent.** Describe the result you want and why it matters.
- **Keep the goal current.** Tell Claude Duet when your objective or priorities change.
- **Check the work.** Review the plan first, then compare the results with your goal.
- **Give feedback.** Say what was good, what to change next time, and why, which helps Claude Duet better understand the goal.